A developer for a property management platform writes a cleanup script that removes old host rules from Claude's configuration. Most deletions succeed, but one returns status `400` with this message:

```text
the Bundle Domain is read-only
```

The script uses the Claude Tag API, which is in beta, limited to Claude Enterprise organizations, and called with `anthropic-beta: experimental-claude-tag-2026-10-21`. "Bundle Domain" is how messages name a domain entry, a rule in a Bundle that allows or blocks hosts. The code `domain_read_only` appears when a request tries to update or delete an entry that is read-only.

The change has to happen outside the API. He opens claude.ai and edits or removes the entry there. If claude.ai doesn't list it, the next step is to ask the organization's Anthropic account team. The script can log entries that return this code for a person to handle.